**Q: Claude Tag API: `reply_mode` set to the string `"mention_only"` gives 400. Why?**

The value has to be an object, and a plain string is refused. Put the mode name in a `type` field and use that object as the value of `reply_mode`:

```json
{"type": "mention_only"}
```

The Claude Tag API (beta, Claude Enterprise organizations only) returns `400` for a string, for an object with no `type`, and for an object whose `type` is unknown. That holds whether the request targets a Slack channel or a workspace.

The four known types are `automatic`, `mention_only`, `always_awake` and `thread`. Send the object to a channel, because only a channel stores a reply mode.